**Claude Console login link, clicked on the same device**

The Claude Console login link arrives by email after you enter your address and click "Continue with email." When you click that link on the same device you used to request it, you are automatically redirected to your logged-in Console account. The behavior differs on another device, where clicking produces a verification code to enter on the original device.